**Q: How do I add a trusted organization for Managed Agents sandboxes, and does the other side need to approve it?**

The other organization has nothing to do. In Claude Managed Agents (beta), trusting an organization lets its API keys and access tokens work in your sandboxes, and the change is made by someone who holds the admin role in the organization that runs the session.

1. Get the ID of the organization that owns the credential.
2. Open the Security page of the Claude Console (https://platform.claude.com/settings/security) and enter the ID under **Trusted organizations for sandboxes**. The list holds up to 20 organizations.
3. Start a new session.

The third step is required, because sandboxes that were already running when you edited the list don't pick up the change.